**Q: How do the commerce-agents demo APIs know who is making a request?**

Identity is settled when the session begins. In the examples of Anthropic's anthropics/commerce-agents repository, a storefront session starts with `POST /api/session`, which names a profile from the vertical's `data/users.json`. A merchant session works differently: it binds to the one merchant that the process serves.

After that, every request carries only the session id, sent in the `X-Session-Id` header. The routes read the principal, meaning the shopper profile or merchant that the request acts for, from that session id. A client therefore names a profile once, at the start of a storefront session, and does not send it again on later requests.